`autoCompactWindow` became available in subagent frontmatter and in `--agents` definitions with Claude Code 2.1.296. Setting it allows a subagent to auto-compact earlier than the main conversation's window. `CLAUDE_CODE_WORKFLOW_SUBAGENT_MODEL`, added in the same release, runs every workflow agent on one model while other subagents keep the models they already use.